A data engineer has written a dozen nearly identical conversion programs for a package that Claude will use. The code looks right when he reads it, and he asks whether reading is enough or whether all twelve need a trial run.

Reading is not enough under the skill-creator skill in Anthropic's financial-services repository. A skill can bundle executable code in its `scripts/` folder, and the guide says added scripts must be tested by actually running them. The purpose is to ensure there are no bugs and that the output matches what is expected. The guide does ease the load for his situation: if there are many similar scripts, only a representative sample needs to be tested. The reason given is to gain confidence that they all work while balancing time to completion. He can therefore run a representative few of his twelve.